# Claude Console and Claude Enterprise compared: securing IP allowlist access

Both organization types can manage their IP allowlist through the Claude Admin API (beta, `anthropic-beta: admin-ip-allowlist-2026-10-22`), but the safeguards and access errors differ.

| Topic | Claude Console | Claude Enterprise |
| --- | --- | --- |
| Specific risk | A write can block production API traffic. | A key with `write:ip_allowlist` survives its creator's role change or departure. |
| Less exposure | A job whose platform has an identity provider can use a short-lived token (WIF). | Read-only tools get `read:ip_allowlist`. |
| Missing scope | A token without `org:admin` gets 404. | An Enterprise Admin API key without the scope gets 403. |

**Shared practices.** Any write credential can admit every IPv4 address or block all covered systems but its own. Keep keys in a secrets manager and delete unused ones, older Console Admin API keys included. Review the list before turning the allowlist on, since a stolen credential can change it from any address while it is off. The Compliance API's Activity Feed logs each added or removed range; without it, a Console organization has no record of who changed the list. Alert when the feed reader gets a 403, as a write can block it.

**Access errors**

- 404 also covers a missing beta header, a credential for the wrong organization type, individual Console accounts and organizations that can't use the endpoints. Contact Anthropic support if the right header and credential still fail.
- 401 means a missing, invalid or workspace-scoped credential, or one created for a parent organization and not in one of its organizations.
- 403 can also mean that the linked account's role can't manage the allowlist.
- 400 `organization_type_not_supported` appears, for example, after leaving Claude Enterprise.
- 403 `ip_allowlist_changes_disabled` means Anthropic sets the list, so it is read-only.
- Organizations managed by a cloud platform get 403 or 404.